Interrupting a turn in VS Code leaves background agents running as of Claude Code 2.1.286, because Escape and Stop reach no further than the current turn; the agent map is where each agent is stopped individually. Opening Claude without any file open also became possible from the status bar, since every window displays the item labeled "✻ Claude Code".